**An RTMS app that receives no audio**

Silence on a Zoom RTMS stream can simply mean nobody is talking, in which case the app waits until a participant speaks. It can also mean the meeting does not have audio enabled, which a look at the meeting's audio settings will show. The remaining possibility is the handshake: `media_type`, the bitmask that selects media, must include AUDIO, whose value is 1, as in `media_type: 1`. The partner-built Zoom Plugin for Claude groups these cases under No Audio Data.